**Printing Claude's reply after a Foundry request in Python**

Suppose a script has called `client.messages.create` on an `AnthropicFoundry` client from the Anthropic Python SDK and stored the result in `message`. The text to display sits inside content blocks, the pieces that make up the reply. To show it, the script visits every block, keeps the ones where `block.type == "text"`, and prints `block.text`. The attribute it iterates over to reach those blocks is `message.content`.

```python
# message = client.messages.create(...) on an AnthropicFoundry client
for block in message.content:
    if block.type == "text":
        print(block.text)
```